Sam, a support engineer, is on a call with a developer who insists that a new revision of their skill never arrived. Sam wants to check from a terminal right away, without writing a program.

One curl command against the Claude API's List Skill Versions endpoint does it. With the skill's identifier in `SKILL_ID` and an API key in `ANTHROPIC_API_KEY`, the call is:

```bash
curl https://api.anthropic.com/v1/skills/$SKILL_ID/versions \
    -H 'anthropic-version: 2026-10-21' \
    -H "Authorization: Bearer $ANTHROPIC_API_KEY"
```

The host is `api.anthropic.com`, the key travels as a bearer token in the `Authorization` header, and `anthropic-version` is set to `2026-10-21`. The JSON reply lists versions under `data`, 20 per page by default. If `next_page` is not `null`, Sam passes its value as the `page` query parameter to see the rest before drawing a conclusion.